**Our server replied 201 with a correct verdict, and it was logged as a failure**

*Any 2xx is success, isn't it?*

Not for Inference hooks in Claude Enterprise. Your AI security server must answer with HTTP 200. Every other status, redirects included, is recorded as `DlpWebhookStatusError`. Such an entry can also display the status your server returned and the size of the request body Anthropic sent, for example `HTTP 413` · `1.3 MB`.

Once you return 200, the body is judged next. A body larger than 64 KiB, or one that isn't a valid verdict, produces `DlpWebhookResponseError`.

Both types count toward the circuit breaker, which stops enforcement after sustained failures from your server. They don't count in shadow mode, where verdicts are returned but a deny blocks nothing.